**Q: I've got a folder of gorgeous photos that capture our brand's mood. If I toss a couple in as style references in QuickDesign, the model will just take them as loose inspiration, won't it?**

No. The QuickDesign skill, in its guidance for nano-banana-2 and Seedance 2.0 R2V, warns against passing random pretty photos as "style references". Its reason is that the model treats every reference as something to anchor on, not as inspiration. A generic mood photo added with `--reference-image` therefore becomes one more anchor in the generation. The skill divides the work this way: prompt text is for vibe, and references are for pixel-accurate identity. Write the mood into `--prompt`, and save the reference slots for things like your avatar and your actual product.